Priya builds a desktop dashboard that shows what her coding agent is doing. Tool calls show up in her feed, but most of the hook scripts her team attached to the agent run invisibly, so she has been tailing a separate log file to see when they fire.

The TypeScript Agent SDK can put that activity into the stream she already reads. Hooks are callbacks or commands that run on events in a Claude Code session. The `query()` option `includeHookEvents` is a boolean that defaults to `false`. Setting it to `true` adds hook lifecycle events as `SDKHookStartedMessage`, `SDKHookProgressMessage`, and `SDKHookResponseMessage`.

```typescript
import { query } from "@anthropic-ai/claude-agent-sdk";

for await (const message of query({
  prompt: "Fix the failing test",
  options: { includeHookEvents: true },
})) {
  console.log(message);
}
```

Lifecycle events for `SessionStart` and `Setup` hooks arrive either way and don't need the option. Some events, such as `Notification`, never produce a started message, even with the option on.